After registering her team's collector with the Claude API, Aiko wants to confirm what the exported spans will carry and where exactly they will be posted.

The answer sits in the `traces` object of the telemetry destination response, which describes the settings of that OpenTelemetry endpoint. It holds four fields: `content_mode`, `enabled`, `endpoint_url`, and `max_content_bytes`.

`content_mode` says what the spans contain, for example `"metadata_only"`. `enabled` says whether the destination receives traces; a false value keeps the other settings. `endpoint_url` is the full URL for traces, and when it is `null` the API posts to the destination's base `endpoint_url` with `/v1/traces` appended. `max_content_bytes` caps the prompts, responses, and tool inputs and outputs in one span, or is `null` if only the API's maximum applies. Under `metadata_only` the value is kept and takes effect once `content_mode` is `content`.